A marketing manager put brand voice, campaign briefs and budget rules into one large skill in his Claude plugin and described it as "marketing help." When he asks Claude for a campaign brief, his rules often don't seem to apply.

A skill is a piece of knowledge or a workflow within a plugin, and Claude draws on it when its description matches the work at hand. If a skill isn't loading when expected, its description is likely too vague. He should restructure the description around three things: what the skill does, when to use it, and what it covers.

Splitting the large skill helps as well. Focused skills with specific descriptions tend to activate more reliably than broad ones, and Claude composes multiple skills when a task spans several areas, such as a brief that also involves budget. All paid Claude plans include plugins.